**Why an idle Claude Code session stops checking on background work**

An idle session that has checked on long-running background work three times and then gone quiet has reached a per-goal limit. Sending a message lifts it, since the user's next message permits another three check-ins. This ceiling of three belongs to the `/goal` command, and it arrived with Claude Code 2.1.246 on August 25, 2026.